**Desktop admin here. How does Claude for M365 lay out its data on Windows? I know the Mac structure and expected the same.**

The layouts differ. On Windows, the Claude for M365 store is divided by signed-in Office account, whereas macOS divides it by Office app. The webview2 folder contains one folder for each signed-in Office account, and each account folder holds two things:

- an IndexedDB folder named after the add-in's address
- a Local Storage folder

The main difference from macOS is in local storage. On Windows it is a single database for the whole browser profile, shared by every address. On macOS, local storage sits inside the folder for one address.